**Python veteran here. I expected `betas=` on `client.models.list()` to be deprecated with a warning first. Does it still work for now in `anthropic` 2.0.0?**

No, it fails outright. Version 2.0.0 is the first Python SDK release for Claude API version `2026-10-21`, and in it both `client.models.list()` and `client.models.retrieve()` have dropped the argument. Passing `betas` is a `TypeError`, and a type checker will flag the call before you run it. The `betas` key is also gone from `anthropic.types.ModelListParams`, so check any code that fills in that type.

Beta headers for Models calls now go through `client.beta.models`, which offers the same methods:

```python
# Before
page = client.models.list(betas=[beta])

# After
page = client.beta.models.list(betas=[beta])
```

Results from the beta methods are `BetaModelInfo` objects, not `ModelInfo`.